`session.status_idle` in Claude Managed Agents (beta) signals finished work only under two conditions when a client follows dynamic workflow runs: no run is open, and `event.stop_reason.type` equals `"end_turn"`. The client's set of open run IDs, filled on `workflow_run.created` and emptied on `workflow_run.status_ended`, supplies the first condition.

Python:

```python
case "session.status_idle":
    if not open_runs and event.stop_reason.type == "end_turn":
        break
```

TypeScript, where `loop` labels the `for await` over the stream:

```typescript
if (openRuns.size === 0 && event.stop_reason.type === "end_turn") break loop;
```